**`output_config`: the home of the effort setting**

`output_config` is a top-level object in a `client.messages.create` request in the Claude API TypeScript SDK. It holds `effort`, which accepts `low`, `medium`, `high`, `xhigh` or `max`. The object sits beside `model`, `max_tokens`, `thinking` and `messages`, and effort is not written inside the `thinking` object.

```typescript
const response = await client.messages.create({
  model: "claude-opus-5-6",
  max_tokens: 16000,
  thinking: { type: "adaptive" },
  output_config: { effort: "high" },
  messages: [{ role: "user", content: "What is 27 * 453?" }],
});
```